**`user_profile_already_linked` and its two causes**

`user_profile_already_linked` is a linking error in Claude Platform OAuth linked billing (beta), raised when a connection, the record tying a Claude organization to an app's user profile, already exists on one side. The start of `error_description` says which side:

| Starts with | Meaning |
| --- | --- |
| `This organization already has an active connection` | The organization is connected through another of the app's profiles |
| `This user profile already has an active connection` | The profile sent is connected to another organization |